**Q: What does the onboarding skill in Claude for Manufacturing actually do?**

It sets the plugin up for one plant on first run. The skill, part of the Claude for Manufacturing plugin in the anthropics/claude-plugins-official repository, asks which ERP, CAD, maintenance (CMMS) and document systems the plant uses and tests the four supported connectors: Microsoft 365, Oracle NetSuite, Infor M3 and Autodesk Fusion. It then takes a bulk drop of the plant's own documents so that it asks only what those documents don't answer. It also profiles the export folder, where the plant's scheduled exports land, and runs a time interview with a clock-skew check, which cross-checks a shared event.